**A host with no provider list in force**

If a Linux or macOS SSH host's managed settings contain neither `"parentSettingsBehavior": "merge"` nor an `allowedProviders` list, no provider list applies there, and Claude Desktop's resume refuses the host. A launcher that starts Claude Code without passing on every option leads to the same result. In the device's `main.log`, the newest line on whether conversations on that host may be resumed then ends in `no_list_in_force`.